**How to Set Up a Claim Chart for a Three-Count Employment Complaint**

Suppose a complaint pleads Title VII disparate treatment, unpaid overtime under the FLSA, and wrongful termination in violation of public policy. The claim-chart skill, in the litigation-legal plugin of Anthropic's claude-for-legal repository, supplies an element template for each count.

1. **Confirm the governing law first.** The templates, which also cover securities, antitrust and trade secret/IP claims, are a baseline and not the controlling law. The jurisdiction's pattern jury instruction or governing statute controls, so check whether it adds, drops or rewords any element, and edit the list before mapping evidence.

2. **Split the Title VII evidence.** The count follows *McDonnell Douglas* burden-shifting. Once the plaintiff makes the prima facie case, the defendant must articulate a legitimate nondiscriminatory reason, and the burden then goes back to the plaintiff to show pretext. The template says the chart should separate prima facie evidence from pretext evidence.

3. **List four elements for the overtime count.** The FLSA must cover the employer-employee relationship, by enterprise or individual coverage. The employee worked more than 40 hours in a workweek, the employer did not pay time-and-a-half for the overtime hours, and the employee is non-exempt. Treat any exemption as an affirmative defense.

4. **Check state law for the termination count.** Its elements vary by state, and the template offers California's *Tameny* formulation as representative. That version needs an employer-employee relationship, a termination or constructive discharge, damages, and a violation of a fundamental public policy that is tethered to a statute or constitutional provision.

5. **Record the choices.** On the chart's `_elements` sheet, note the template used, the pattern instruction or statute consulted, and any jurisdiction-specific modifications.